**Python SDK, Claude Managed Agents. Which agent version does a session get if I pass only the agent ID?**

It gets the latest version as of the moment the session is created. The agent `version` is optional at session creation. Omitting it, or using the string shorthand such as `agent="agent_abc123"`, resolves to the latest. To pin a specific version for reproducibility, pass an object with `type`, `id` and `version`.

```python
# Latest version at session-creation time
session = client.beta.sessions.create(
    agent="agent_abc123",
    environment_id=environment_id,
)

# Pinned to version 3
session = client.beta.sessions.create(
    agent={"type": "agent", "id": "agent_abc123", "version": 3},
    environment_id=environment_id,
)
```

With the first form, sessions created before and after an agent update can use different configurations.